Projects in chat, in Claude Enterprise, are covered as Eligible Services under versions of Anthropic's Business Associate Agreement (BAA) accepted after December 2, 2025. The coverage applies to projects in chat only. Projects in other products are not covered, even if they are accessible in the organization. As with other Claude Enterprise features, the Primary Owner must first activate HIPAA compliance under "Data and privacy" in organization settings and accept the BAA.